"Cognitive amplifier" is the phrase Michael Carpenter of Twilio chose for Claude Code, in contrast to a tool executor. His evidence was 35 sessions of work without functioning tools, which still yielded a published npm package, 7 specialized subagents, 31 documented architectural decisions and 8 validated use cases. Carpenter did not dismiss the tools; he said that after the repair, deep validation exposed bugs beyond the reach of manual testing. The tools had been missing because of a broken MCP server in his development system, the Feature Factory.